**So my local Cowork project got moved to my Claude account. That means all my files were uploaded and taken off my drive, right?**

No. When Claude Desktop moves a Claude Cowork project that was created from a folder on your computer, the project's folders and files stay on that computer. Nothing is uploaded, and nothing is deleted.

Earlier sessions on that computer stay there as well, and they remain listed under the project in Claude Desktop. What goes to your account is the project's name, description, and instructions, plus a copy of its memory if memory is on for your account.

This move happens in Claude Desktop on Pro, Max, and Ultra plans. On Team and Enterprise plans, it happens once Chat and Cowork unified is on for you.